Adding a custom header, an extra body field or an extra query parameter to a Claude API call is possible in Ruby even when the parameter is undocumented, and it works for any endpoint. One warning applies. If an added name matches a documented parameter, the added value wins, which is why only trusted input data belongs there. The Anthropic Ruby SDK takes these values as `extra_headers`, `extra_body` and `extra_query`, nested under `request_options:`.

```ruby
request_options: {
  extra_query: {my_query_parameter: value},
  extra_body: {my_body_parameter: value},
  extra_headers: {"my-header": value}
}
```